Picking a bucket that can receive Transcripts and Safety Cases is one answer to a particular attach failure in Enterprise Frontier Safeguards (beta) on Claude Platform, and asking your Anthropic account team is the other. The failure arises when you omit `transcripts_storage` from the Admin API attach request, for instance after your bucket was refused in that field, and Anthropic refuses the trimmed request too. The error to recognize is `transcripts_storage_required`.